Suppose a team has already taken the free savings on its Claude API workload and now has to choose how much intelligence to pay for. Its first question is whether the model it runs has a newer version. A yes means testing the upgrade first; a no means running an effort sweep on the current model, trying it at different effort levels. Those two steps open the set of single-model tradeoff levers, which in full covers the choice of model, the effort level, re-running failed tasks at a higher setting, budgets and caps, and an elapsed-time clock.